A developer might put a package registry's hostname in `allowed_hosts`, use `packages` in a Claude Managed Agents environment, and still receive a 400. Under `limited` networking, a host entry for the registry does not unlock `packages`. The setting that does is `allow_package_managers`, which is `false` unless changed and has to be switched on, as in this JSON:

```json
{
  "networking": {
    "type": "limited",
    "allow_package_managers": true
  }
}
```